**`ANTHROPIC_GOOGLE_CLOUD_LOCATION`**

`ANTHROPIC_GOOGLE_CLOUD_LOCATION` sets the location for Claude Models on Google Cloud (Anthropic managed), the Anthropic-operated Claude API reached through a Google Cloud project. Location is one of the values, along with the project ID and workspace ID, from which the beta SDK clients build the endpoint URL. Its default is `global`, and it should stay at `global`.

```bash
export ANTHROPIC_GOOGLE_CLOUD_LOCATION="global"  # same as the default
```